**Q: I don't own a passport. Someone told me that's the only document that works for Claude's age check. True?**

That's mistaken. ID verification, one of the methods for confirming you're 18 or over on Claude, covers documents such as a passport, a driving license or a national ID card. You take a photo of the ID and upload it from your device. Whether your particular document qualifies depends on your country and on the provider handling the check, since accepted IDs vary by both. Anthropic's providers are Yoti and Persona. If you are verifying with Yoti, its full list of supported documents is at https://developers.yoti.com/identity-verification/supported-documents.